**Q: Zoom peering numbers. Which classic scopes exist?**

A: Three. The Zoom plugin's classic OAuth scopes reference, in the `anthropics/knowledge-work-plugins` repository, lists these scopes for E164 numbers sent via the peering API:

- `phone_peering:master` is for viewing and managing subaccounts' E164 numbers sent via the peering API.
- `phone_peering:read:admin` is for viewing the E164 numbers sent via the peering API.
- `phone_peering:write:admin` is for viewing and managing those numbers.

Zoom's classic call log and call recording families each have five scopes, including plain `read` and `write` versions for the user's own data. The peering family in this reference has only the `master` scope and the two `:admin` scopes.